A marketing coordinator at an outdoor clothing brand uploads the logo files, brand guidelines, and some website screenshots while making a landing page mockup with Claude. Afterward she asks the workspace Owner whether those files vanish when she closes the tab.

They don't. On Claude Team and Enterprise plans, design assets, brand guidelines, screenshots, and other materials that users upload when creating designs and docs are stored persistently. They fall under the same data retention and deletion policies as other Anthropic products for organizations, so the Owner can answer her from those policies.

One limitation belongs in the same answer: Claude Design doesn't currently support data residency requirements.